**So the `assets/` folder in a skill is for files that end up in Claude's output, and Claude isn't meant to load them into context. Have I got that right?**

That is correct. The skill-development skill in Anthropic's plugin-dev toolkit describes `assets/` as files not intended to be loaded into context but used within the output Claude produces. Its use cases are templates, images, icons, boilerplate code, fonts and sample documents that get copied or modified. Examples include `assets/logo.png` for brand assets, `assets/slides.pptx` for PowerPoint templates and `assets/font.ttf` for typography. Two benefits are given: the folder separates output resources from documentation, and it enables Claude to use files without loading them into context.